A wedding-planning app is winding down an experiment with Claude in Slack. The last item on the developer's checklist is "send two empty lists, confirm both come back empty, done."

Empty lists aren't proof that the access is gone. In the Claude Tag API (beta, header `experimental-claude-tag-2026-10-21`, Claude Enterprise organizations only), a Bundle grants Claude repository access through a write access list and a read-only list. Clearing both with Update Bundle Repositories leaves in place whatever reads never showed:

- repositories of a personal account
- a GitHub Enterprise host on a port other than 443, or one set up twice
- a disconnected GitHub organization
- a repository that the GitHub App stopped reaching

The checklist needs a step to change that access in claude.ai. The API offers one exception: adding `owner/*` drops access to repositories the GitHub App stopped reaching in that GitHub organization.